**New permission prompts for `docker` and `file` commands**

*After updating, Claude Code asks permission for some `docker` commands and even for `file`. Isn't `file` read-only? These used to just run.*

Both prompts came from Claude Code 2.1.214 (July 18, 2026). That release added permission prompts for `docker` commands, including the Podman `docker` shim, that carry daemon-redirect flags: `--url`, `--connection`, `--identity`, and Podman's remote mode. Such commands previously ran without a prompt.

For `file`, the change depended on the options used. Commands with `-m`/`--magic-file` or `-f`/`--files-from` had been auto-allowed as read-only, and 2.1.214 changed them to require permission. So look at the flags on the command Claude wants to run: one of those listed is what triggered the prompt you didn't get before.